For a GTK desktop app on Linux that uses the native Zoom SDK, three jobs need an owner: drawing the interface, handling events and showing video. The Zoom plugin's SDK Wrappers and GUI Integration guide gives video rendering to SDL2, event handling to Glib signals, and the interface to GTK widgets, with `Gtk::Window` and `Gtk::Box` as examples. The app reaches `libvideosdk.so` with direct C++ calls, and the whole upper layer is a C++ GTKmm application.